MGT underwriting review still applies to every small-business commercial insurance quote that a licensed agent prepares with Claude. Two actions are outside what Claude does in this workflow: binding coverage, so that the insurance takes effect, and collecting payment. These limits are stated in the Claude marketplace listing for the MGT Quoting plugin.